**Which Analytics API field answers which token question**

For one figure covering all input and output, prompt cache traffic included, read `total_tokens` in a usage row from the beta Claude for Government Analytics API. Input that never touched the prompt cache, in either direction, is reported as `uncached_input_tokens`. Input served from the cache is `cache_read_input_tokens`. Input written into the cache falls under `cache_creation`, where 5-minute writes appear as `ephemeral_5m_input_tokens` and 1-hour writes as `ephemeral_1h_input_tokens`. The tokens that Claude generated in its responses are counted in `output_tokens`.